Rosa maintains a small server that lets an AI assistant look up orders for an online shop. When a lookup crashes, she wonders how much of the failure to send back to the client, and where the rest should go.

Her server is an MCP server, and the security guidance in the best practices reference of the mcp-builder skill (in the anthropics/skills repository) covers this with four rules for error handling. Internal errors should not be exposed to clients. Security-relevant errors should be logged server-side. Error messages should be helpful but not revealing. Resources should be cleaned up after errors.

For Rosa, this means the client receives a message that helps it without revealing internals, any failure that matters for security is written to her own server logs, and whatever the failed lookup was holding gets released.